**Q: I'm new to administering our Claude organization and wanted to put a budget on PR Steward before anyone uses it. I looked all over the Usage page and can't find anything about it. Am I in the wrong place?**

You're in the right place, but early. The monthly limit for PR Steward, which pushes fixes to GitHub pull requests, is changed in **Organization settings > Usage**, under **Services**, in the **PR Steward** row. That row appears only after PR Steward is first turned on. If you have only the Claude Ship Admin permission, ask an Owner to set the monthly spend limit during setup.

Per-repository controls are elsewhere. To change a repository's spend cap or its monthly spend limit, open that repository's **Edit** dialog on the **Claude Ship** page.